NumbersGame is a plugin listed in the Claude plugin marketplace on claude.com. Its subject is bookkeeping, and it names two accounting products: QuickBooks Online and Xero. The listing describes the plugin as "QuickBooks Online and Xero bookkeeping inside Claude," meaning that the bookkeeping work for those two products takes place within Claude.